Much of the internal tooling, benchmarks and reporting infrastructure behind Freedom Forever's permit automation was built using Anthropic's command-line tool for agentic coding, Claude Code. The solar installer also gains automatically as its agent framework improves, according to Anthropic's case study. VP of Product Rob Richardson gave an example in which the team deleted its custom workarounds and simply switched on a new capability, adding, "That kind of speed matters." The capability was structured outputs, and the framework was Claude Agent SDK.